**Worked example: pricing a banner with the Print.com connector for Claude**

A creative professional ordering a banner is one of the users that Print.com BV names for its Print.com connector for Claude, alongside print resellers pricing a job and franchise businesses ordering a run of flyers. This example follows such a designer through one conversation in Claude.

1. **Configure the banner.** The designer tells Claude which product is wanted and works through its settings. The connector allows any product to be configured down to its finishing options.

2. **Look at add-ons.** Next comes a question about which accessories go with the banner. Through the connector, users can discover relevant accessories and add-ons for any product and add them.

3. **Ask for the price.** Once the configuration is settled, the designer asks what it costs. According to Print.com, the connector returns a real-time, exact price for any specific product configuration, so that a quote is accurate before the user commits.

4. **Pass the configuration on.** A customer wants to see the banner as configured, so the designer asks Claude for a link. The connector generates a shareable selector URL for the configured product. This is the same link that the Print.com website uses, and it is meant to be passed to a colleague or a customer.

Print.com sums up the question behind jobs like this one as "what would this cost and when could it arrive?" and claims that its connector answers it in a couple of messages.